**`git is not installed on this Mac` in Claude Code**

This Claude Code message reports that a step needed git and the only git it found was Apple's stand-in at `/usr/bin/git`. The developer tools that supply a working git are missing from the Mac. Claude Code doesn't launch the stand-in and prints this text in its place, for example as part of a longer message:

```text
git is not installed on this Mac. To install it, run xcode-select --install, then try again.
```